A 400 error that appears after a cost-cutting change on the Claude API may come from an attempt to turn reasoning off or give it a budget. Certain current Claude models refuse requests whose `thinking` configuration is disabled or budgeted. Before proposing any change to `thinking`, confirm what the specific target model accepts, and use the effort parameter when the goal is less reasoning spend.